Model support for vaults, the per-user credential collections of Claude Managed Agents (beta, header `managed-agents-2026-04-01`), covers twenty model IDs:

- Fable: `claude-fable-5-2`, `claude-fable-5-1`, `claude-fable-5`
- Mythos: `claude-mythos-5-2`, `claude-mythos-5-1`, `claude-mythos-5`, `claude-mythos-preview`
- Opus: `claude-opus-5-6`, `claude-opus-5-5`, `claude-opus-5`, `claude-opus-4-8`, `claude-opus-4-7`, `claude-opus-4-6`, `claude-opus-4-5-20251101`
- Sonnet: `claude-sonnet-5-6`, `claude-sonnet-5-5`, `claude-sonnet-5`, `claude-sonnet-4-6`
- Haiku: `claude-haiku-5-5`, `claude-haiku-4-5-20251001`

Vaults let credentials for third-party services be registered once and then referenced by ID when a session is created.